**One Launch Radar scan, in sequence**

Launch Radar is a Claude Managed Agent template in anthropics/claude-for-legal that checks a product team's launch tracker for launches likely to need legal review. A scan moves through these stages.

**Stage 1: the schedule fires.** Timing is configured outside the agent, in a scheduler such as cron, Temporal, Airflow or EventBridge. The default is a weekly run with a 6-week horizon, and 4–6 weeks is the typical range. The horizon reaches the agent in the steering event, with examples in `steering-examples.json`. Between scans, a single ticket can be triaged on demand when a product manager pings the product counsel with "is this a problem?"

**Stage 2: tickets are read.** The `tracker-reader` worker, the only tier that touches untrusted tracker content, uses read-only connectors to Linear, Jira (atlassian) and Asana. Its tools are limited to `Read` and `Grep`. It returns the launches as a length-capped, schema-validated JSON list.

**Stage 3: launches are classified.** The `risk-classifier` worker takes that validated list and the user's calibration file as its inputs, and has neither MCP nor network access. It shares a tier with the orchestrator, and the tier's tools are `Read`, `Grep`, `Glob` and `Agent`. Within that tier, the read-only Linear, Jira, Asana and Drive connectors belong to the orchestrator alone, which has no Write tool and leaves raw ticket bodies unparsed.

**Stage 4: the memo is written.** The `memo-writer` worker produces the radar memo.

**Branch: a full review is needed.** For a launch that calls for a full legal review memo, the orchestrator emits a `handoff_request` for the `launch-review` skill and drafts nothing inline. `scripts/orchestrate.py` routes it, and the skill runs in a fresh session.